Wind shifts constantly during a regatta, so a sailing tactics assistant on `claude-opus-5-6` overwrites the forecast in the chat's first message each time a new reading arrives. Even chats started today end up with a 400 error about a thinking block "bound to a different conversation".

Preserved thinking on the Claude API ties each thinking block to the content ahead of it. Overwriting the first message changes that content, and the prefix check then rejects the thinking that followed. While the code keeps overwriting, new conversations can hit the error as well.

The lasting fix is an append-only integration: the first message stays as sent, and each new wind reading goes in as an update at the end of the conversation. The beta setting `prefix_mismatch_behavior: "drop_block"` (header `anthropic-beta: thinking-binding-controls-2026-08-01`) can carry already affected chats meanwhile, but shouldn't stay on to hide the overwriting.